**A 404 response for a service account membership lookup**

Status 404 from `GET /v1/organizations/workspaces/{workspace_id}/service_accounts/{service_account_id}` is what the Claude API sends when the requested service account has been archived. Someone debugging that response should check whether the account behind `service_account_id` is archived. An archived workspace shows up differently, as a 400. The route that behaves this way is Get Service Account Workspace Member, in the beta organization API.